**Google Cloud, Anthropic managed: how do I list workspaces, and what goes in the auth header?**

Use an access token from gcloud as the bearer token, and send the request to `claude.googleapis.com`. On Google Cloud (Anthropic managed), the List Workspaces call of the beta organization API looks like this:

```bash
curl https://claude.googleapis.com/v1/projects/$ANTHROPIC_GOOGLE_CLOUD_PROJECT/locations/global/claudeOrganization/invoke/v1/organizations/workspaces \
    -H 'anthropic-version: 2026-10-21' \
    -H "Authorization: Bearer $(gcloud auth application-default print-access-token)"
```

The URL includes your project from `ANTHROPIC_GOOGLE_CLOUD_PROJECT`, the `global` location and `claudeOrganization/invoke`, followed by the usual `/v1/organizations/workspaces` path. The command `gcloud auth application-default print-access-token` produces the token inline for the `Authorization` header.